**Using Amazon Bedrock from Claude Code without AWS credentials**

Developers can work in Claude Code with no AWS credentials when their organization places its own server in the **Bedrock base URL** field of the Enterprise Admin Console and picks **Identity provider sign-in (OIDC)** under **Credential kind**. They authenticate to that server with the `/login` command instead. A server entered in that field, other than the endpoints that belong to Amazon Bedrock itself, is called an Amazon Bedrock proxy.